Which Claude model did Anthropic release on June 9, 2026 with a tagline about security and biology? The tagline is "most capable model for cybersecurity and biology research". A researcher drawn by that description will find a second label beside it, "Verification required", so the researcher's organization must first be verified through an Anthropic verification program. Both labels belong to Claude Mythos 5, whose Claude API model ID is `claude-mythos-5`.